Dmitri wrote a working MCP (Model Context Protocol) server months ago. Every teammate who wants it in Claude Desktop has to follow his page of setup instructions, and most of them come back with questions.

He can convert the server into a desktop extension, a single-click installable package that spares users from configuring JSON files and managing dependencies. The conversion takes two steps. He adds a `manifest.json` file containing the required metadata to the MCP server's directory, and then he packages it with this command:

```
mcpb pack
```

Teammates install the packaged .mcpb file in Claude Desktop through Settings > Extensions, "Advanced settings", and "Install Extension…" in the Extension Developer section.